**Timing and method for setting a new tunnel chart in Argo CD**

Passing the upgrade's checks comes first: only then does an Argo CD Application get the chart for a new Claude Enterprise MCP tunnel release. Next, look at your Argo CD version. Below 3.1, the Application is given the exact version of the verified chart, once that chart has been copied to a registry with immutable tags that you control. From 3.1 onward, the chart's digest goes in `targetRevision`.